A developer looking for Zoom's own sample code, sorted by product or SDK, can find a curated list inside the Zoom plugin for Claude. The list groups official github.com/zoom repositories under headings such as Meeting SDK, Video SDK, REST API and Webhooks. It ships in Anthropic's knowledge-work-plugins repository on GitHub, in the `partner-built/zoom-plugin` directory, and the file that holds it is `skills/general/references/community-repos.md`.